**Memo to a New Teammate: Where Our Three Claude Projects Should Run**

You asked why our Go projects don't all use the same part of Claude Platform. Here is the reasoning for each.

**The weather lookup in the travel app.** This is a small feature: Claude gets a question and calls one of our functions. We use the Messages API through `BetaToolRunner` in the Anthropic Go SDK. It is in beta and runs the tool use conversation loop for us, and it is recommended over coding that loop by hand. Tools come from the package `github.com/anthropics/anthropic-sdk-go/v2/toolrunner`, imported along with `github.com/anthropics/anthropic-sdk-go/v2`.

**The research agent.** For anything that is an agent, Claude Managed Agents is the default surface, so we start there.

**The catalog cleanup.** Checking and rewriting 3,000 product listings is not an agent. It is one step repeated over many items, and the Messages API can do it. Managed Agents is a second way to build a large job of this shape. Before choosing it, we need to weigh three points:

- Managed Agents is in beta.
- It is not available on every platform, so we must confirm that ours has it.
- The listings would have to be uploaded as files or provided by mounting a GitHub repository.

Because the cleanup fans out across listings, a Managed Agents version could use dynamic workflows, meaning many agents that work through the pieces of the job in phases. The same feature applies when a job calls for a team of agents. Each agent in a run uses tokens, so that session needs a budget. The budget amount is expressed in cents: "500" means $5.